When a person unlinks a third-party app or deletes their Claude account, the app's developer can't count on hearing about it from Anthropic. An app designed to wait for that notification is leaning on something developers are told not to rely on. The caution applies to apps that use Sign in with Claude, which is in beta.